"I know which job eats my week, but it has too many moving parts to hand off," says Lena, who coordinates volunteers for a food bank. Her monthly scheduling involves sign-ups, reminders and last-minute swaps, and she cannot see where to begin.

Anthropic field marketer Adam Ward addresses this case in his tips for getting started with Claude Code. His first suggestion is to pick a repetitive task you already do manually. If the problem still feels too big, he says to use Claude as a thought partner to break it into steps.

Lena could open the way Ward opens his own Claude Code sessions: explain that she is not technical, describe the specific challenge, and ask Claude to work with her step by step. Ward often records himself explaining a problem and gives Claude the transcript so that it has the business context.